Tax, grants and hiring are the areas where Anthropic's Small Business plugin has flows built today for US rules. US federal estimates and 1099s are handled by `tax-season-organizer` and `/tax-prep`. Opportunity sources drawn from US federal and state portals belong to `grant-rfp-writer`. An onboarding paperwork list of US forms is part of `hiring-screener`. An offer letter on US employment terms, which already carries a jurisdiction disclaimer, comes from `job-post-builder`.